Your pipeline needs no separate code path for the case where manual edits are locked. A script that sets Claude's instructions through the Claude Tag API (beta, for Claude Enterprise organizations only) gets the same response before and after an owner enables the lock, and that is true of all endpoints. The lock in question is Claude Tag read-only mode, which restrains people in claude.ai and Slack.